**Can I revoke a Plugin share through the API?**

*I found `GET /v1/organizations/plugins/{plugin_id}/shares` and assumed I could also add or remove shares from my script. Where's the write call?*

There isn't one. In the Claude Plugins API, which serves Claude Enterprise organizations, shares are read-only. A share is a grant of a member-owned Plugin to the whole organization, an RBAC Group, or a single member, and members give and withdraw those shares in claude.ai.

Your script can list the shares, but any change happens in claude.ai. You also don't need to work out who granted each entry: every share that this endpoint returns was given by the Plugin's `owner`.